**An effort level is just a label like `high` or `medium`, so why would I need to rerun evals after a Claude model upgrade?**

The labels stay the same, but a setting tuned on one model may not suit the next. Claude Sonnet 5.6 calibrates its levels differently from Claude Sonnet 5.5. For Claude Opus 5.5, test several levels on your own tasks, and for Claude Opus 5, run a fresh effort sweep on your evals instead of reusing older settings.

Requests that never set `output_config.effort` shift as well. Claude Sonnet 5.6 defaults to `medium`, one level below earlier Sonnet models that support effort. Claude Opus 5.5 also defaults to `medium`, one level below the `high` default of Claude Opus 5 and earlier Opus models.